At a hospital supplier, account names look like `DOMAIN\user`. A developer there connects from a Mac, and Claude Desktop answers with "This computer's ssh refuses a backslash or dollar sign in user names".

On a macOS or Linux device, this card means the app couldn't pass such a user name to the OpenSSH client. The last line under **View details** decides the fix. Hers says `needs the Include line in this file to use a full path`, so she opens the file that the line names and writes the `Include` path out in full, starting with `/`.

Two other endings call for no editing. If the last line says `couldn't find which system ssh_config this ssh reads` or `couldn't write that file`, the user tries again.